A parking-garage operator's Owner closed a browser tab too soon while making the credential for the software that links the occupancy MCP server to claude.ai. She also can't remember what lifetime she picked.

The credential is a connect token for a Claude Enterprise MCP tunnel, which a tunnel client uses to connect. It is shown once, so it has to be copied at creation. The steps for an Owner are:

1. Open the tunnel's page in claude.ai.
2. Under **Connect tokens**, click **Create connect token**.
3. Enter a name and select a lifetime under **Expires in**.
4. Copy the token and record when it expires, to track expiry dates.

The token is powerful: any tunnel client that connects with it can receive any request for the tunnel. She sends it to the engineer through the organization's secrets manager.